**Telling a company-specific change from an industry-wide one with Claude**

Widening margins at one company could reflect something particular to that firm or a shift across its whole industry. Asking Claude to set those margins beside peer margins helps settle which it is. Accelerating growth in a segment can be tested in a similar way, by having Claude check whether competitors show the same trend. Both are examples of follow-up analysis, the practice of letting initial findings determine the next request during financial analysis in Claude.